`stop_reason: "tool_use"` in the Claude Messages API signals that Claude is calling a tool which your application has to run. Each call is a content block of type `tool_use` that carries the tool's `name` and `input`. This Python SDK pattern, where `execute_tool` is your own function, runs each one:

```python
def execute_tool(name, tool_input):
    return f"Weather in {tool_input.get('location', 'unknown')}: 72°F"

if response.stop_reason == "tool_use":
    for block in response.content:
        if block.type == "tool_use":
            result = execute_tool(block.name, block.input)
```

Return the result to Claude so that it can produce the final response. Resumable Messages (beta) has separate steps.